Halfway through setting up a florist's offer letter for electronic signature, the browser steps break down. The shop's owner, Aiko, needs to know what the alternative is and whether anything will go out unseen.

The job-post-builder skill in Anthropic's Small Business plugin defines a fallback for when DocuSign is unavailable or the browser flow fails at any step. Claude is told to draft an email through the connected mail connector, Gmail or Microsoft 365, with the offer letter attached and a note to upload it to DocuSign manually.

Aiko must be shown that draft before it is sent. The skill states that the fallback "does not lower the approval bar; it is the same gate reached a different way." In the normal flow, that gate keeps the DocuSign envelope as a draft until the user confirms they have reviewed it.